**Which event answers which question about a subagent's state?**

A dashboard for a Claude Managed Agents multiagent session (beta) can get each agent's state by reading `/v1/sessions/{session_id}/events/stream`, known as the primary thread.

- Did a new thread appear, and for which agent? Look for `session.thread_created`, with `session_thread_id` and `agent_name`.
- Has it begun doing something? That is `session.thread_status_running`.
- Is it waiting for input, and why did it stop? `session.thread_status_idle` tells you, through its `stop_reason`.
- Is it closed to input for good? The signal is `session.thread_status_terminated`.